Gideon, an IT administrator at a design agency, is sorting a quarter's worth of changes to workspace API spending caps. He wants to group them by where each request came from, and so far he has been guessing from the time of day.

The Compliance API from Anthropic has a field he can group by. In the feed at `GET /v1/compliance/activities`, the `workspace_spend_limit_updated` activity, which records a change to the amount of a workspace-level API spend limit, has a `request_source` field with three possible string values:

- `"admin_api"`
- `"console"`
- `"unspecified"`

The field is also optional and nullable, so a record may omit `request_source` or set it to null. Gideon's report needs a bucket for each of the three strings and a way to handle records with no value, which differ from records that literally say `"unspecified"`.